**I have a helper annotated `headers: httpx.Headers` that gets `raw.headers` from a `.with_raw_response` call. What's the correct type on `anthropic` Python SDK 1.x?**

Use `httpx2.Headers`. On raw and streaming responses in SDK 1.x, `.headers`, `.url` and `.http_response` are all types from `httpx2`, the maintained fork that replaced `httpx` as the SDK's HTTP layer. Annotations and `isinstance` checks map across by name:

| Attribute | Old name | New name |
|---|---|---|
| `.http_response` | `httpx.Response` | `httpx2.Response` |
| `.headers` | `httpx.Headers` | `httpx2.Headers` |
| `.url` | `httpx.URL` | `httpx2.URL` |

The body of your helper can stay as written, since the attributes on these objects are unchanged. A lookup such as `raw.headers["request-id"]` works as it did on 0.x.